**Q: I assumed ModelMancer ships as a bundle of several components. Is that right?**

No. ModelMancer, the Claude marketplace plugin whose listing says it chooses a Claude model and effort level for each task and helper agent, shows only one item under "What's included." That item is a file named `register.ts`, and the listing labels its type as a hook. Nothing else appears in that list, so the plugin's listed contents come down to that single hook.